**I'm new here. I signed up for the Claude Console on my own and want an Admin API key so I can see Claude Code analytics, but I can't make one. What am I missing?**

You need an organization first. Admin API keys can't be created from an individual Claude Console account. Open the Organization settings page in the Claude Console, at `platform.claude.com/settings/organization`, and set up an organization there.

This step matters for your goal because the Claude Code Analytics API, which returns daily Claude Code usage and productivity metrics from `/v1/organizations/usage_report/claude_code`, is part of the Admin API and requires Admin API credentials. With a Claude Console organization in place, you can use the Admin API with that organization.